**Microsoft Foundry deployment names in Claude Code's `/model` picker**

A Microsoft Foundry deployment name is the value Claude Code uses as the model name on that provider, and it is defined by the user. For that reason, Claude Code never recognizes a pinned ID on Foundry. Mapping a model to the deployment name through `modelOverrides` doesn't change this. By default, the pinned model's row in the `/model` picker displays the deployment name and not the model's name.